To find out which versions of the MCP tunnel software exist for Claude Enterprise, and which digests go with them, an operator looks at the published release information. Versions and digests are both provided there, which is relevant when installing the tunnel stack with Helm or Docker Compose, or when upgrading an existing deployment. The reference topic holding this information is titled Releases.